**Q: Since srt is secure by default, I assume a sandboxed process can't read anything until I allow it. Is that right?**

Not for reads. Anthropic Sandbox Runtime (srt) treats reading as deny-then-allow: it is permitted everywhere by default, and an empty `denyRead: []` gives full read access. You deny regions with `denyRead`, then re-open specific paths inside them with `allowRead`, which takes precedence over `denyRead`.

To block access to SSH keys:

```
denyRead: ["~/.ssh"]
```

To block all of `/Users` except the workspace:

```
denyRead: ["/Users"], allowRead: ["."]
```

In the second case the workspace stays readable even if it sits inside `/Users`, because the allow entry wins over the broader deny.